**The fields of a `search_result_location` object**

`"search_result_location"` labels a citation in a Claude Messages API response as pointing to a `search_result` block, the block type for your own citable content. All search result citations use this `type`. Six further fields accompany it: `source`, `title`, `cited_text`, `search_result_index`, `start_block_index` and `end_block_index`.

```json
{
  "type": "search_result_location",
  "cited_text": "Backups run nightly.",
  "source": "kb://backup",
  "title": "Backups",
  "search_result_index": 0,
  "start_block_index": 0,
  "end_block_index": 1
}
```

The first three are text values (`title` may be null), and the last three are integers.